**Default model** is a setting on seat tiers in Claude for Government, added in release 2026.10.14.1. It came with an option called **Always start with the default model**, which needs Claude Desktop 2.110.0 or later. The Compliance API includes both settings in its activities for creating a seat tier and for updating one.